**Can a subagent farm out part of its own task to another agent? One of my workers in a Claude Managed Agents (beta) multiagent session gets big jobs, and I'd love for it to split them further.**

It can't. In a multiagent session, only the session's coordinator delegates, which limits delegation to a depth of 1: the coordinator, and the subagents directly below it. Anything deeper is a validation error. In practice, putting an agent that has its own `multiagent` field on a coordinator's roster makes the create or update request fail.

Do the splitting at the top instead. The coordinator can break the big job into independent pieces and delegate each one, and each piece runs in its own thread with a fresh context window, in parallel in the same container.